# Troubleshooting Claude Tag Bundles: questions and answers

A Bundle in the Claude Tag beta organization API holds instructions and grants such as Plugins, repositories, credentials and domains, and it is attached to Slack channels or workspaces.

**Why does Get Bundle show no Plugins or repositories?**
`GET /v1/organizations/claude_tag/bundles/{bundle_id}` does not return what the Bundle grants. Four other endpoints do: Get Bundle Plugins, Get Bundle Repositories, List Bundle Credentials, which includes no secret, and List Bundle Domains.

**Why is a session still using the old instructions?**
That session was running when Update Bundle changed them. Running sessions keep the instructions they started with, and the new text applies to sessions that start afterward.

**How quickly does deleting a credential take effect?**
After `DELETE /v1/organizations/claude_tag/bundles/{bundle_id}/credentials/{credential_id}`, Claude Tag stops sending the credential within about a minute. The access to hosts that the credential gave is deleted with it, and the deletion cannot be undone.

**Does that deletion revoke the secret?**
It does not. Deleting the credential from the Bundle does nothing to revoke the secret at the service.

**How can a request succeed against a host that a Bundle Domain blocks?**
A Bundle Domain is a rule in a Bundle that allows or blocks requests. One possible cause is another Bundle, because a Bundle attached closer to the channel can override a block.

**Why did a method such as `POST` stop working after a host was allowed?**
By default, allowing a named host covers `GET`, `HEAD` and `OPTIONS` and nothing else. It also stops other methods that only the environment had allowed.